A matching tool name proves nothing about where a tool comes from. Another MCP server can offer its own `search_docs`, and that tool is not part of the Claude Platform docs MCP server. The test is whether the server's name contains `claude-platform`. Claude Code makes this visible by starting the full name with `mcp__` and the server name, which yields a name such as `mcp__claude-platform-docs__search_docs`.